Sandbox network access is the control that determines what an agent's commands can reach in self-hosted Claude Managed Agents. A worker, the program that runs the agent's shell and file tools, has the access that you allow its container, VM, or other sandbox, and each command run through that worker has identical access. The egress gateway is a separate, optional component. If you run it, it opens its own connections to the hosts that you list for it and sends them the credential values that you stored for them.